Viktor, an Owner of an Enterprise organization, is cleaning up after a reorganization. He wants three unused Claude Code environments gone and has searched the edit dialog and the admin page for a delete button. He found one for only one of the three.

The difference is who hosts them. For an Anthropic-hosted cloud environment, neither the environment dialog nor the **Cloud environments** admin page offers deletion. Such an environment can be archived: its creator opens it for editing, selects **Archive environment** and confirms, and an Owner archives a shared one from the **Cloud environments** page.

A self-hosted environment, with an ID of the form `ccpool_...`, can be deleted by an Owner from that same page. Viktor deletes the self-hosted one and archives the other two, after moving their cloud scheduled tasks elsewhere, since archiving turns those off.